**`--release-idle-session-min` startup warning**

`--release-idle-session-min` is a flag of the Claude Code self-hosted runner that gained a startup warning in version 2.1.318 (November 4, 2026). The warning appears in two cases. In the first, the flag is the last argument and has no value; it is still ignored. In the second, its value consists only of spaces; that value is still read as `0`.